A wealth manager once received a valuation file whose scenario grids were half empty, with a note asking her to finish them by hand. The dcf-model skill in Anthropic's financial-services GitHub repository rules that out for the discounted cash flow (DCF) models it has Claude build.

Every data cell in a sensitivity table, a grid that tests two assumptions against each other, must hold a working formula. The formula takes the row header value (for example, WACC = 9.0%, where WACC is the weighted average cost of capital) and the column header value (for example, Terminal Growth = 3.0%), recalculates the full DCF with those assumptions and returns the implied share price. Linear approximation shortcuts, placeholder text, empty cells and notes about manual steps are forbidden. Complexity is no excuse; Claude is told to generate the formulas with a Python loop, so the tables work when the file opens.